A 400 error can appear when a Claude model without programmatic tool calling support is given web search version `web_search_20260209` or newer with default settings. Those versions normally run search from code execution for dynamic filtering, and such a model requires direct calls. The error message names the remedy. The same remedy serves anyone who wants direct search with no filtering: set the tool's `allowed_callers` field to `["direct"]`, as in this Python tool list.

```python
tools=[{"type": "web_search_20260209", "name": "web_search", "allowed_callers": ["direct"]}]
```